**Pull request: stop agent work cleanly on SIGTERM**

*Scope:* our FastAPI service, run by uvicorn, that handles webhooks for a Claude Managed Agents (beta) self-hosted worker through the Python SDK. The change adopts the pattern of Anthropic's sample handler.

*What changes*

Each delivery of `session.status_run_started` starts a task running `run_queued_work()`, the coroutine that drains the work queue. Those tasks are now tracked, and one function cancels them:

```python
inflight: set[asyncio.Task[None]] = set()

async def shutdown() -> None:
    for task in inflight:
        task.cancel()
    await asyncio.gather(*inflight, return_exceptions=True)
```

Inside the handler:

```python
task = asyncio.create_task(run_queued_work())
inflight.add(task)
task.add_done_callback(inflight.discard)
try:
    await asyncio.shield(task)
except asyncio.CancelledError:
    return {"status": "shutting down"}, 503
return {"status": "ok"}, 200
```

*Why*

Canceling and then gathering gives a running work item the chance to upload changed memory files and remove its store directories before the process ends. Finished tasks leave the set through the done callback, so `shutdown()` touches only what is still running.

The shield keeps cancellation in the hands of `shutdown()`. A delivery that is dropped or times out no longer takes the item down with it. The handler still answers `ok` only after the work completes, and answers 503 if its wait is canceled.

*Deployment note*

`shutdown()` is awaited in the FastAPI lifespan, in the code after `yield`, which uvicorn runs on SIGTERM. uvicorn lets open requests finish before it reaches that hook, and our requests stay open while work runs. The start command must therefore set `--timeout-graceful-shutdown` to bound the wait.